A background compaction request (beta, Claude API) can still be pending when the conversation loop ends. The program should then wait for it and make the swap, so that the in-flight summary isn't lost before the conversation is saved or continued. In Python, `pending.result()` does the waiting, and `sent` is the number of messages the request held:

```python
if pending is not None:
    summary = pending.result()
    if summary.stop_reason == "compaction":
        history[:sent] = [{"role": "assistant", "content": summary.content}]
executor.shutdown()
```